A code reviewer on an SAPUI5 team is skeptical of automated fixes. She asks how a tool decides what to change and how it confirms that the change worked. For UI5 Modernization, a plugin on the claude.com marketplace for SAPUI5 and OpenUI5 applications, the answer to both questions is the UI5 linter.

The plugin includes 19 specialized fix skills, each invoked by a slash command, and they target specific UI5 linter rule categories. Every skill uses the UI5 linter for both detection and verification: the linter finds the problem and then checks the result. The categories include global namespace elimination, deprecated control replacement, module dependency resolution, and CSP compliance, among others. To see this on one category, she could run a single skill:

```
/fix-deprecated-controls
```